**What the Zoom plugin's AI Services reference is for**

`ai-services.md`, the "Zoom AI Services API" reference in the partner-built Zoom plugin for Claude, is intended for endpoint discovery and inventory. For guidance on Zoom Scribe workflows, webhooks and mode selection, it directs readers to a different part of the plugin, the `scribe` skill, which it lists as the product skill for this area. The plugin lives in Anthropic's knowledge-work-plugins repository on GitHub.